**Worked example: splitting two workloads between Claude Opus 5.6 and Claude Sonnet 5.6**

A software company runs a repository-wide refactoring agent that works for hours and a small agent that writes unit tests for one function at a time. Each uses 30 MTok (million tokens) of input and 5 MTok of output per month.

The launch prices of December 21, 2026 give these figures:

| Model | Input per MTok | Output per MTok | Monthly cost |
|---|---|---|---|
| `claude-opus-5-6` | $4 USD | $20 USD | 30 × $4 + 5 × $20 = $220 |
| `claude-sonnet-5-6` | $2 USD | $10 USD | 30 × $2 + 5 × $10 = $110 |

At equal token volumes, Claude Sonnet 5.6 cost half as much as Claude Opus 5.6.

The refactoring agent matches Claude Opus 5.6, which was built for long-running agentic coding and knowledge work. The test writer matches Claude Sonnet 5.6, which was built for well-scoped coding, agent, and enterprise workloads. The split totals $220 + $110 = $330, against $440 with both agents on Claude Opus 5.6.

Each half of the plan carries a condition. Claude Opus 5.6 requires 30-day data retention unless the organization is eligible to use it with zero data retention (ZDR). The test writer previously ran on Claude Sonnet 5.5 without setting effort, so it received that model's `high` default, whereas Claude Sonnet 5.6 defaults to `medium`. The team tries several effort levels, sets one explicitly, and then reruns the estimate with the token counts it measured.